**Q: I already give Claude a definition of every category. Why would adding example tickets change anything?**

Definitions describe a category in general terms, while examples show how tickets with similar language were labeled in practice. That helps most when two categories are close in meaning. The Claude Cookbook guide "Classification with Claude", which uses Claude Haiku 5.5, keeps its category definitions in the prompt and adds few-shot examples: labeled past tickets, retrieved by semantic similarity to the new one.

Take an insurance ticket that mentions "unexpected charges." Both "Billing Disputes" and "Billing Inquiries" deal with charges. Retrieving past tickets from those two categories helps Claude understand the subtle difference between them. Retrieval happens per ticket, so each query gets the examples most relevant to its own wording.